# App permissions for computer use in Claude Desktop

Computer use lets Claude, working from the Code tab of Claude Desktop, control apps on a macOS or Windows desktop. It is available on Pro, Max, and Ultra plans and in public beta on Team and Enterprise. Turning it on does not hand over every app at once. Three mechanisms govern access app by app.

**The approval prompt.** When Claude first needs an app, the session displays a prompt with two choices, **Allow for this session** and **Deny**. The prompt states how much control Claude would get. For apps that reach widely across the machine, such as terminals, Finder or File Explorer, and System Settings or Settings, it carries an additional warning about what approval grants.

**The access tier.** The level of control follows from the app's category, and no setting changes it:

| Tier | Permitted actions | App categories |
| :- | :- | :- |
| View only | Seeing the app in screenshots | Browsers, trading platforms |
| Click only | Clicking and scrolling, without typing or keyboard shortcuts | Terminals, IDEs |
| Full access | Clicking, typing, dragging, keyboard shortcuts | Most other apps |

The caps on browsers, terminals, and IDEs steer Claude toward dedicated tools, such as the Browser pane or Claude in Chrome for web work and Bash for shell commands.

**The Denied apps list.** The **Computer use** section of **Settings > Capabilities** has a **Denied apps** option. An app added there is rejected with no prompt, and Claude can't interact with it directly. The block has a limit: actions in an allowed app may still affect the denied app indirectly.